An advertiser who wants to ask about Realize campaigns in plain language, get a performance report, or change campaigns, ad items and conversion rules by describing the change can do all of this from Claude. The tool for it, found in the claude.com plugin marketplace, is the Realize Plugin. Its description covers both reading and writing (querying, reporting, creating and updating) and names the Realize remote MCP as what powers it.